An NFT marketplace's finance associate needs to know what one Ethereum token was worth in dollars at the moment of a 2020 transfer. TRES Finance offers the `getStatelessPricing` GraphQL query for pricing a single asset at a specific time, and the tres-cost-basis skill in its Claude Code plugin uses it.

```graphql
query GetStatelessPricing(
  $platform: Platform!,
  $assetIdentifier: String!,
  $currencies: [Currency]!,
  $timestamp: DateTime
) {
  getStatelessPricing(
    platform: $platform,
    assetIdentifier: $assetIdentifier,
    currencies: $currencies,
    timestamp: $timestamp
  ) {
    prices
    assetClassId
    symbol
  }
}
```

```json
{
  "platform": "ETHEREUM",
  "assetIdentifier": "0x...contractAddress",
  "currencies": ["USD"],
  "timestamp": "2020-11-24T09:01:26Z"
}
```

`platform`, `assetIdentifier` (such as a contract address) and `currencies` are required, while `timestamp` is optional. The query returns `prices`, `assetClassId` and `symbol`. The `prices` field is a JSON object keyed by lowercase currency, like `{"usd": 0.015}`, even though the request spells the currency `"USD"`.